**The resumption token in a follow-up batch**

A resumption token continues a turn that paused in a Claude Message Batch under the Resumable Messages beta. It goes back in a new batch as soon as the results are in hand:

```json
"resumption": { "type": "enabled", "token": "Er0BCkYIBxgC..." }
```

The resuming request must not be streamed, since batches have no streaming support. One round may not be enough, so inspect the new batch's results, send back any token found, and repeat until the turn ends.